**`metadata` on `anthropic_beta_agent`**

`metadata` is an optional map of strings on the `anthropic_beta_agent` resource in the Anthropic Terraform provider. It stores arbitrary key-value pairs on a Claude Managed Agents agent. The map may contain at most 16 pairs, a key may be up to 64 characters long, and a value may be up to 512 characters long.

```terraform
metadata = { foo = "bar" }
```